A platform engineer at a small game studio has been asked where the team's written-up feature ideas should live, and is tempted to create a new repository for them. Anthropic's AI-native SDLC playbook points to something simpler when there is a single product. These idea files are `intent.md` proto-specs, and the simplest home for them is an `intent/` folder in the product repo. The reason given is that this keeps the artifact chain, the sequence of committed files each stage hands to the next, beside the code derived from it. A dedicated intent repo is only worth the overhead when intent spans many repositories. In a monorepo, the home is a directory. For a studio shipping one game from one repo, the folder is enough.